**`for await` and `finalMessage()`: either can reject on bad tool JSON**

`for await (const event of stream)` and `await stream.finalMessage()` are the two places where the TypeScript Claude SDK can report unparseable input from an `eager_input_streaming` tool. The SDK builds the input object at `content_block_stop`, the event that closes the block, and the error rejects whatever is being awaited then. That is the loop when events are iterated and the final read otherwise, so one `try` should hold both.

```typescript
try {
  for await (const event of stream) { /* handle event */ }
  const message = await stream.finalMessage();
} catch (err) {
  // handle only the parse error; rethrow the rest
}
```